Auto, the Claude Enterprise model router that Anthropic introduced in beta on December 14, 2026, carries no additional charge. Each chat session is billed at the standard rate for the model Auto picks. At launch that model was Claude Haiku 5.5, Sonnet 5.5, or Opus 5.5, so a session routed to Opus 5.5, for example, is billed at the standard Opus 5.5 rate.